On a freshly set up laptop, a bootcamp instructor named Hannah is writing setup notes so that her students get Ruby code intelligence in Claude Code. She needs to list what has to be in place.

The Ruby LSP plugin for Claude Code has a short procedure. First, install the plugin. Second, ensure that Ruby 3.0+ is available in the environment. Third, install the language server, which is the program that supplies the code intelligence, in one of two ways. One is a command:

```
gem install ruby-lsp
```

The other is a line added to the project's Gemfile:

```ruby
gem 'ruby-lsp'
```

Hannah's notes can offer either route. Once the plugin is enabled, Claude Code automatically gains Ruby code intelligence.